**Validation passes, but the plugin won't install**

A Claude Code marketplace can get through `claude plugin validate` and still list a plugin that can't be installed, because a relative `source` in `marketplace.json` that names a nonexistent directory isn't flagged at that stage. The failure comes later as `Source path does not exist: <path>`, with the placeholder replaced by the absolute location Claude Code looked in. It's printed when you run `claude plugin install`:

```bash
claude plugin install my-first-plugin@my-marketplace
```